Every morning a volunteer project lead opens a pile of new bug reports and feature requests that nobody has sorted, sized or tagged. She wants to see how another team automated that first pass.

Warp's issue triage agent, described on claude.com on August 26, 2026, does this job. It is triggered whenever someone files a new GitHub issue: a GitHub Action fires an agent that analyzes the issue for complexity and feasibility, assigns labels, and suggests a direction for the fix. The agent runs off an inner skill file. A skill is a file-based encoding of knowledge kept out of the raw prompt, and this one holds the domain knowledge about what each label means and how to research the codebase before acting. It is also the file that Warp's improver skill edits when maintainers leave feedback.